**Q: Am I right that a new Anthropic organization webhook could get events before my server is able to check their signatures?**

Yes. The Anthropic Terraform provider's documentation for `anthropic_beta_organization_webhook` warns about this gap. Deliveries can start as soon as the endpoint is created, but the signing secret is not a Terraform attribute, so you do not have it yet at that moment. The receiver cannot verify those signed requests until you have regenerated the secret and stored it. Regeneration is an API call made with the resource's `id`:

```
POST /v1/organizations/webhooks/{webhook_endpoint_id}/regenerate_signing_secret
```

The gap runs from the creation of the endpoint until the value returned by that call has been stored.